An HVAC contractor's office runs an agent that answers technicians' questions about equipment. Its searches keep turning up hobby forums, while Marcus, the developer, wants answers drawn from two manufacturers' sites.

The web_search tool in Claude Managed Agents (beta, header `managed-agents-2026-04-01`) can filter by domain. Its config is an entry with `name: "web_search"` in the `configs` array of the built-in toolset `agent_toolset_20260401`. Setting `allowed_domains` returns only results whose host is a listed domain or a subdomain of one:

```json
{
  "type": "agent_toolset_20260401",
  "configs": [{
    "name": "web_search",
    "allowed_domains": ["example.com", "example.org"]
  }]
}
```

With that entry in `tools` on `POST /v1/agents`, a result from `docs.example.com` also qualifies. Had Marcus wanted only to remove the forums, he could use `blocked_domains`, which never returns results from the listed domains or their subdomains. He has to pick one, because the two fields cannot be combined. Each list holds at most 64 entries, and an empty list is rejected.